**Claude for Intune on personal devices not enrolled in Intune**

Claude for Intune, the managed Claude iOS app, needs no app assignment on personal iPhones and iPads that aren't enrolled in Intune (app protection only). Admins don't have to add or assign it in Intune. Employees install "Claude Intune" from the App Store and sign in with "Continue with Microsoft", after which the app-protection policy applies. That policy must exist first, or employees are signed out right away. Listing the app in Company Portal is optional: add it as an iOS store app and assign the user group as "Available with or without enrollment".